Claude for Manufacturing's customer-inquiry-intake skill lists each quote line's geometry in `geometry_inputs` (name, type, revision, source) and sets `geometry_path` to one of five values. `C2` is a drawing, the normal case. `C1` is a STEP or 3D file with no drawing: imported and read, nothing generated, and STEP import is unverified. `B` is a drawing plus a different prior part's model named as the starting point, adapted and saved as new; without it, C2. `A` is written specifications only, a ROM (rough order of magnitude) at most, never a firm quote. `none` is a repeat part's number only, priced from its routing after Gate 3, or a question.